`anthropic-ingest` and `anthropic-read` divide the handling of retained data in a customer-held Enterprise Frontier Safeguards (EFS) S3 bucket between a writer and a reader.

| Policy | S3 actions | Folders | KMS actions |
|---|---|---|---|
| `anthropic-ingest` | `s3:PutObject`, `s3:AbortMultipartUpload`, `s3:ListMultipartUploadParts` | `slab/`, `media/` | `kms:GenerateDataKey`, `kms:Decrypt` |
| `anthropic-read` | `s3:GetObject`, `s3:GetObjectVersion`, prefix-limited `s3:ListBucket` and `s3:ListBucketVersions` | `slab/`, `media/`, `slab-manifest/` | `kms:Decrypt` |

The S3 grants extend to the same folders under `safeguards-data/`. A `kms:ViaService` condition limits the KMS grants, which name only the bucket's key, to use through S3.